**The Admin API keys tab in the Claude for Government tenant admin portal**

Admin API keys is the tab where Claude for Government tenant administrators create and revoke API keys with tenant-wide reach. A key can stream audit events for every organization in the tenant, along with tenant-level activity, to a SIEM or log management system, or it can read usage and estimated cost across organizations. In tenants where the tab is labeled **Compliance API keys**, its keys only stream audit events.